The 3-statement-model skill in Anthropic's financial-services repository opens its audit categories with currency consistency and ends them with credit metric thresholds. The currency check requires the currency to be identified and documented in Assumptions, the same currency symbol and scale on all tabs, and a units row that matches the model currency. The credit check flags metrics as Green, Yellow or Red based on covenant thresholds and gives a summary of any red flags.